**"Applied as managed policy" keys in Claude Desktop on 3P**

"Applied as managed policy" names the Claude Desktop on third-party (3P) configuration keys that the app supplies as policy to Code sessions, where Code is the embedded Claude Code interface. The sandbox's folder and network limits are examples. Claude Code's own managed settings can replace this policy. The limits on shell commands also depend on where the sandbox runs and on what runs outside the sandbox. The sandbox can hide saved logins.